The employment-legal plugin's cold-start-interview skill, in Anthropic's claude-for-legal repository, gives Claude an explanation for non-lawyer users and tells it to deliver this once rather than on every output. Claude says that all features remain open to them: research, review, drafting and tracking. Two things change. Outputs are framed as research for attorney review instead of verdicts like "GREEN — sign it", and Claude pauses before steps that have legal consequences.